The second request that hits the cache is the point at which a Claude Platform agent recovers the extra cost of caching its tool definitions. That extra cost is the cache write, billed with a 25 percent markup over the base price of input tokens. An agent handling high request volume reaches its second cache hit early, so the sensible move is to turn on prompt caching for tool definitions at the very beginning instead of waiting for the agent to grow.